**The start of a long transcript is missing but the end is there. Corruption?**

*An old Cowork session that the user kept returning to now opens partway through.*

Retention can cause exactly this. The Claude Enterprise Compliance API captures a local session (one run on a user's machine) as the series of Claude API calls, or inference calls, that the client makes, and retention applies to each call individually. The oldest calls age out first while later ones remain. Once every call has aged out, the session is not returned at all.

No field announces that a session is partly expired or finished. Local sessions have no server-side lifecycle status, so the object has `updated_at` but no `status`, and retention alone governs whether the session is visible.